A general contractor collects hours in mismatched forms: a foreman's spreadsheet for one site, a photographed paper sheet for another. He tracks labor by job and wants everything in one consistent layout before totals are run.

The payroll-prep skill in Anthropic's small-business plugin ends its timesheet-pulling step by normalizing the data, meaning it reshapes whatever arrived into one row per person per day. Each row holds:

- date
- in
- out
- break
- regular hours
- overtime hours
- PTO
- the job or class, if the business tracks labor to jobs

The last field applies to the contractor because he assigns labor to jobs. A business that doesn't track labor that way leaves it off. The layout is the same whether hours came from Gusto, QuickBooks Payroll or an upload, and totaling hours and flagging anomalies are the steps that follow.